**Which tools relate to orders and options**

Hana runs a small bakery and manages her own savings at Questrade. Before connecting her account to Claude, she wants to see which of the available operations touch on trades, as opposed to viewing balances or quotes.

She finds the answer in the Claude marketplace listing for the Questrade plugin, which names every tool, or named operation, of the Questrade MCP server. Three tools have "instruction" in their names:

- `create_order_instruction`
- `create_option_instruction`
- `get_instruction`

Two of the names begin with `create`, one for an order instruction and one for an option instruction. The third begins with `get`. In its description, the listing puts the trading side this way: a user can "explore trades" and "discuss potential trades," all through conversation with Claude. Hana can read the full tool list at https://claude.com/marketplace/plugins/questrade.